An IT administrator manages Claude Code settings for sixty engineers from a central place. She has just changed a rule, and she wants nobody to begin a session until the newest version of those settings has reached their machine.

The policy setting `forceRemoteSettingsRefresh`, added in Claude Code 2.1.92 on April 4, 2026, was built for this. Once she sets it, the CLI holds startup until it has freshly fetched the remote managed settings, which are the settings she maintains centrally.

The setting is fail-closed: when the fetch does not succeed, Claude Code exits instead of carrying on. She should tell her engineers about that before she turns it on, because anyone whose fetch fails will see the CLI quit at launch.